Inference hooks, a Claude Enterprise feature, send the conversation transcript to an AI security server (an HTTPS service run by the organization or its security vendor) for an allow or deny verdict before inference. Each request carries the whole conversation, so a denied message travels again with every later message. A server that evaluates the whole transcript denies those later requests as well. The conversation continues only after the user removes the denied content from what the app sends next, and that includes any file Claude would read again.